**An error or a browser window: which feature does which**

A device with no usable OS identity broker, whether Linux or an affected Windows or macOS machine, produces two different outcomes in Claude Desktop on 3P. If the system browser opens in the broker's place, that is the behavior of managed MCP servers. An error pointing to the browser flow as the alternative, with no automatic switch to a browser or device code, is the default for inference sign-in: Microsoft Foundry, LLM gateway, Amazon Bedrock and Workforce Identity. Foundry and Workforce Identity have no fallback option at all.